How much of a tool's answer gets kept? A systems administrator at a ferry operator asks this while planning an agent that reads passenger-count exports from a scheduling database, and she has been guessing from trial runs.

Her setup is self-hosted Claude Managed Agents, with the database exposed through a Model Context Protocol (MCP) server. MCP servers supply agents with tools for working in other systems. For a result from such a tool, the self-hosted server stores up to 8 MiB, and that figure is the ceiling she can plan around. A response larger than 8 MiB is refused, and the model reads an error in place of the result.

She can bring the stored amount down by lowering `mcp.max_result_bytes` in the MCP server settings. Storage and reading also differ: long results are shortened, so the model might see only part of a stored export.